An organization that wants to see each member's period-to-date spend alongside that member's effective spend limit can request the effective-limit report from the Claude API's beta Spend Limits API. A row of this report covers one member and is a `BetaSpendSummary` object. The endpoint that provides it is List Effective Spend Limits, a `GET` on the path ending in `/spend_limits/effective`.

```
GET /v1/organizations/spend_limits/effective
```